**Sending only the part that changed**

A translation agency's admin tool fetches a whole access rule before every edit, because its author fears that anything left unsent will be wiped. Today the only change is the path that Claude may read.

The fetch isn't needed for this edit. With the Claude Tag API (beta, Claude Enterprise organizations only), an update to a domain entry, a Bundle's allow or block rule, takes `match`, `action`, or both. Omitted fields keep their values, including fields nested in `match`. This Python call replaces the path list and leaves the rest alone:

```python
client = anthropic.Anthropic()

domain = client.beta.organization.claude_tag.bundles.domains.update(
    "apr_01Tk7mWb4XcQ9dF2yLs8Vn3e",
    bundle_id="capp_011CZkZjLP1cWxj5EtMmdgbq",
    match={"path_patterns": ["^/docs/"]},
)
```

One case differs. An update that switches between allow and block must send `ports`, `methods`, and `path_patterns` with the new `action`, or it returns `400` with no error code.